A finance analyst at a logistics firm keeps asking the IT lead what staff conversations in Claude Desktop roughly cost, and the IT lead has been working it out by hand in a spreadsheet. The app's managed configuration, the settings an administrator deploys to users' machines, has keys for cost estimates.

Claude Desktop v1.37937.0 (2026-08-25) added three of them:

- `inferenceModelPricingEnabled`, a `boolean`, shows estimated cost.
- `inferenceModelPricingMultiplier`, a `number`, is the price multiplier.
- `inferenceModelPricing`, an `object[]`, holds the model pricing.

These are the MDM key names, which the IT lead deploys through a plist or the registry. One later change matters on a mixed fleet: v20.24353.0 (2027-01-05) raised the multiplier's highest value from 1 to 10, and older versions ignore a value above 1 and can block WSL sessions.